AdWhispr Ads, a plugin for Claude, launches complete ad campaigns from chat after a one-time setup. The user connects their own Meta, Google, or TikTok ad account once via OAuth, an authorization protocol. After that, the available campaign types are Google Search, Performance Max, TikTok video, and Meta single-image or carousel ads from the user's own creative library.